Reviewing the files inside a particular plugin release in a Claude Enterprise organization starts with downloading them, which the Plugins API does through `GET /v1/organizations/plugins/{plugin_id}/versions/{version}/content`. To look up the version without that download, drop the suffix and call `GET /v1/organizations/plugins/{plugin_id}/versions/{version}`. A pipeline uploading another release sends `POST /v1/organizations/plugins/{plugin_id}/versions`, and the history of releases comes from `GET /v1/organizations/plugins/{plugin_id}/versions`.